**Questions about dropped thinking blocks on Claude Opus 5.6**

*When does the Claude API drop a thinking block?*
Dropping relates to the prefix check, which compares the `system` prompt, `tools`, and messages before a returned thinking block against their earlier state. On Claude Opus 5.6, an ordinary Messages API request that fails gets a 400 error by default. The API drops the failing blocks when a request asks for that, and it can also drop them for batch items.

*How do Message Batches behave?*
An item that fails the check produces no error by default, and the API can drop its failing blocks instead.

*How does a request opt in?*
It carries the beta header `anthropic-beta: thinking-binding-controls-2026-08-01` and a `block_binding` object in `thinking`. Any `display` setting sits alongside:

```json
{
  "thinking": {
    "type": "adaptive",
    "display": "summarized",
    "block_binding": { "prefix_mismatch_behavior": "drop_block" }
  }
}
```

*Is one such request enough?*
No. Each remaining request in the conversation needs both the header and the field.

*What is lost?*
The request succeeds without the reasoning in the dropped blocks, and output tokens can go up as a result. For that reason `"drop_block"` is a stopgap.

*Is there another way to handle an edit that can't be avoided?*
Yes. When a running conversation already contains an edit, or needs one such as a changed tool definition, and would fail the check on Claude Opus 5.6, it can instead be finished on its current model with none of the migration changes applied.